**A session blocked by a single temporary error**

One HTTP error or one missing command can block a session in a Claude Code self-hosted environment, a public beta for Team and Enterprise plans. Unblocking takes either a new message from a user or an Owner choosing **Retry** on the session in the **Activity** tab. The orchestrator treats a hook status of 2 or more as grounds to block right away, and `curl --fail` returns `22` while an uninstalled command returns `127`. Those statuses become the exit status of the `spawn-runner` hook, which starts on-demand runners, when it is a shell script using `set -e`.